**Java SDK. With thinking on, long analysis requests to Claude stop mid-sentence or give no answer text at all. What do I change?**

Check the value you pass to `.maxTokens()`. Thinking, the reasoning Claude does before answering, counts toward that limit along with the answer. Long thinking can use all of it before the answer starts.

There are two remedies. Raise the limit so reasoning and answer both fit, or lower effort, the setting for how readily and how deeply Claude thinks, so less of the limit goes to reasoning.

The same limit has other spellings if your team works in several languages: `max_tokens` in the Messages API and Python, `maxTokens` in PHP, and `MaxTokens` in C# and Go.